`BetaManagedAgentsBedrockMemoryStore` is the object returned by the beta Update a Memory Store endpoint for Claude Managed Agents on Amazon Bedrock. It represents a memory store, a named container for agent memories. An example 200 response contains `id`, `archived_at`, `backend`, `created_at`, `created_by`, `description`, `metadata`, `name`, `resource_arn`, `type` and `updated_at`, with `type` set to `"memory_store"`.

```json
{
  "id": "memstore_01Wf3kQ8tZxB2mVr7HcJ4aNd",
  "archived_at": null,
  "backend": {"type": "managed"},
  "created_at": "2026-03-15T10:00:00Z",
  "created_by": {
    "arn": "arn:aws:iam::111122223333:role/ExampleRole",
    "role_id": "AROAEXAMPLEID",
    "type": "role_actor"
  },
  "description": "Per-user preferences and project context.",
  "metadata": {},
  "name": "User Preferences",
  "resource_arn": null,
  "type": "memory_store",
  "updated_at": "2026-03-15T10:00:00Z"
}
```